# Worked example: the Enable Claude Tag in Slack switch won't turn on

Priya is an Owner of her company's Claude organization. Colleagues report that Claude in Slack says Claude Tag has been turned off and that a Claude admin can turn it back on. She opens `claude.ai/admin-settings/claude-tag`, but the **Enable Claude Tag in Slack** switch can't be turned on. Hovering over it shows:

> Your organization's policy doesn't allow changing this setting.

**Interpreting the tooltip.** A compliance configuration on the Claude organization is blocking Claude Tag. The Slack reply is misleading in this case: it says an admin can restore the feature, yet not even an Owner can turn this switch on.

**First check.** Priya looks at which Claude organization the Slack workspace is paired to. Pairing is the link between a Slack workspace and a Claude organization, and a company with several organizations can end up linked to an unintended one. Had that happened, an Owner there could revoke the pairing so the workspace could be paired correctly.

**What she finds.** The workspace is already paired to the intended organization. Her next move is to ask the account team about creating a separate Claude organization without that configuration, and then to connect the Slack workspace to that organization instead.

**Before revoking anything.** Priya notes what a revocation costs. It deletes the workspace's Claude data, which includes its memory, its channel configurations, its sessions, and the routines set up in its channels. There is no way to undo the deletion.